A backend developer finds a small parsing package with no stated terms anywhere in its repository. His instinct is that silence means he can use it freely. The `/oss-review` skill in Anthropic's claude-for-legal ip-legal plugin takes the opposite position: a license-unknown dependency is classified as "needs review," not permissive.

The skill gives its reason directly: "An unclassified dependency should stop a ship decision, not slip through." It treats under-classifying as a one-way door, because shipping on a permissive-by-default assumption can become a source-disclosure obligation or an injunction months later, while over-flagging lets an attorney narrow the list in review. His package would appear among the top-of-memo flags and go to an attorney before it ships. If the package is load-bearing and its license cannot be determined, the skill rates it 🔴 Critical.